# Troubleshooting: null or missing values on a Bedrock session thread

These entries cover the session thread object in Managed Agents (beta) on Amazon Bedrock, as returned by the Claude API's Archive Session Thread endpoint. A session thread is an execution thread within a session.

**`usage` is null, and reading `usage.input_tokens` fails.** The thread has not run yet. `usage` holds the thread's cumulative token usage and stays null until the thread first runs. Check for null before reading inside it.

**`stats` is null too.** The cause is the same. Timing statistics such as `active_seconds`, `duration_seconds` and `startup_seconds` live in `stats`, which is also null before the first run.

**`parent_thread_id` is null.** This is the session's primary thread. The field names the thread that spawned this one, and the primary thread has no such parent.

**`archived_at` is null.** Null is the value for a thread that is not archived. For an archived thread, the field is a date-time saying when archiving happened. The other two date-time fields, `created_at` and `updated_at`, give the creation time and the last update time.

**`agent.description` or `agent.system` is null.** The agent had no description or no system prompt set. Both fields are null if unset.

**The multiagent roster is not in the thread's `agent`.** It is omitted there by design. A thread's `agent` is a snapshot of the resolved agent definition from thread creation time, and it leaves the roster out. Read the session's `agent` to get it.